Tracing a delete in a Claude Enterprise Frontier Safeguards (EFS) Amazon S3 bucket back to the Anthropic job behind it requires CloudTrail data events on that bucket. Each event names the role and a source identity, the value that states the session's job. Seeing `anthropic-efs-purge` points to the media-erasure role and `anthropic-efs-verify` to the verify role. The four values `anthropic-efs-maint-manifest`, `anthropic-efs-maint-rewrite`, `anthropic-efs-maint-reclaim` and `anthropic-efs-maint-backstop` belong to maintenance. The ingest and read roles use `anthropic-efs-ingest` and `anthropic-efs-read`. Files removed by lifecycle expiry leave no such event.